**The reason for a denial lives in the Console, not in the response**

Rereading the error body won't explain why Anthropic refused to trade a Kubernetes service account token for a Claude API access token. Under Workload Identity Federation, the refusal arrives as status `401`, typed `authentication_error`, carrying only the words `Authentication failed`. An engineer who needs the actual deny reason opens the Claude Console and goes to `https://platform.claude.com/keys/workload-identity?tab=history`. That address is the authentication history page.